**The page object returned by `client.beta.sessions.list`**

The page object from `client.beta.sessions.list` in the Python SDK exposes `.data` (the Claude Managed Agents sessions, beta), `.next_page` and `.prev_page`. The `agent_id` argument restricts results to one agent. `.prev_page` is `None` on the first page and `.next_page` is `None` on the last. Either cursor goes back in as `page`, and the object is also directly iterable for forward-only traversal.

```python
first_page = client.beta.sessions.list(limit=1, agent_id=agent.id)
second_page = client.beta.sessions.list(
    limit=1, agent_id=agent.id, page=first_page.next_page
)
previous_page = client.beta.sessions.list(
    limit=1, agent_id=agent.id, page=second_page.prev_page
)
```